Claude Desktop's Linux beta announcement, published by Anthropic on June 30, 2026, stated which plans include the app's three parts. Chat, Claude Cowork, and Claude Code are available on all paid plans, according to that announcement. The three come together in one app, which runs in beta on Ubuntu and Debian for x64 and arm64 machines.